**My framework already parses the JSON, so stringifying it again should be the best input for the Zoom signature check, shouldn't it?**

No, that is the fallback. The webhook verification reference in the partner-built Zoom plugin (anthropics/knowledge-work-plugins) recommends the raw body bytes captured by your web framework, to avoid JSON re-serialization mismatches, where the re-stringified text differs from the body that arrived. The body is part of the hashed message, so such a difference changes the computed signature. The plugin's example picks the body this way:

```javascript
// Prefer raw body bytes captured by your framework to avoid JSON re-serialization mismatches.
const body = req.rawBody ? req.rawBody.toString('utf8') : JSON.stringify(req.body);
```

When `req.rawBody` exists, it is decoded as UTF-8 and used. `JSON.stringify(req.body)` runs only when no raw body is available.